**Estimating the work: what a Go developer writes under each tool-use approach**

Anthropic's Go SDK offers two ways to let Claude call tools: the beta tool runner, which manages the loop, and a manual loop, which the application manages. They differ in how much code lands on the developer.

**Schemas.** On the runner, `jsonschema` tags on a Go struct produce the schema automatically. In a manual loop each tool is a `ToolParam` whose input schema is spelled out as a map:

```go
addTool := anthropic.ToolParam{
    Name:        "add",
    Description: anthropic.String("Add two integers"),
    InputSchema: anthropic.ToolInputSchemaParam{
        Properties: map[string]any{
            "a": map[string]any{"type": "integer"},
            "b": map[string]any{"type": "integer"},
        },
    },
}
```

**Tools from an MCP server.** Budget no time for adapter code on the runner. After `go get github.com/anthropics/anthropic-sdk-go/v2/mcp`, the SDK converts the server's tools into runner tools, and their schemas and results should be left to that conversion.

**The loop.** A manual loop adds three recurring tasks: examining `StopReason`, running the requested tools, and feeding `tool_result` blocks back.

**When the larger estimate is justified.** The extra code pays for control in three cases: a tool call that a person has to approve first, custom logging, and conditional execution. A fourth case leaves no choice, because the runner does not support async tools. Those need a manual loop built on the async-tools pattern, which replaces the standard loop described above. Every other project should be estimated on the tool runner, the recommended choice.